When estimating what a compromised self-hosted worker could touch on Claude Models on Google Cloud (Anthropic managed), count every workspace in its Google Cloud project, including ones the worker was never intended to serve. The reach is project-wide in Claude Managed Agents (beta) on this platform because of the worker's IAM role, which applies to each workspace that the project contains. Untrusted workloads therefore belong in separate projects.